**When the revisions disagree, does Claude pick the newer one, or what happens?**

It is told not to pick. The `supplier-quote-request` skill in Claude for Manufacturing instructs Claude to name both revisions, both sources and both dates, and to leave the conflict unresolved. The reasoning is that this is a controlled-document question with an owner, and the skill is not that owner. In the skill's sample report, the document library holds 4471-B at Rev C, dated 2026-06-11, while the NetSuite item master records Rev B and open demand on PO-8841 was placed against Rev B. The report closes: "I need document control to confirm which revision this sourcing action is against before anything goes to a supplier."